**Q: I fetched a Confluence page in `atlas_doc_format`, and the `value` field is a string rather than an object I can walk with jq. How do I work with it?**

That is expected. In the Confluence Cloud API, `atlas_doc_format` is one of the page body formats, and its `value` is a nested JSON string: JSON encoded as text inside the outer JSON. The confluence-api skill in Anthropic's claude-tag-plugins repository gives a `jq` recipe for each direction.

When reading, parse the string:

```
jq '.body.atlas_doc_format.value | fromjson'
```

When writing, turn your document back into a string:

```
jq -n '{representation:"atlas_doc_format", value: ($adf | tojson)}'
```

Here `$adf` holds the document, and `tojson` stringifies it so that `value` is sent as text.